A backend engineer at a travel company suspects that his booking agent calls one tool far more often than needed. So far he has counted print statements in the terminal by hand.

The Claude Cookbook "Tool evaluation" notebook (September 10, 2025; Python, Anthropic SDK) records this for him. In its evaluation report, every task has a Tool Calls field, a JSON object keyed by tool name. Each tool's entry holds `count`, the number of calls, and `durations`, a list with one timing per call. The sample report's sphere surface-area task looked like this, with the list of seven timings shortened here:

```json
{
  "calculator": {
    "count": 7,
    "durations": [
      8.916854858398438e-05,
      9.226799011230469e-05
    ]
  }
}
```

To check his suspicion, he finds the tool's name among the keys and reads `count`. To spot a single slow call, he scans `durations`.